A research programmer wants to run slow image analysis on lecture video from Zoom meetings. She knows the analysis can't sit in the function that receives frames, but she isn't sure what should go there instead.

For the Zoom Windows Meeting SDK, the Zoom plugin's raw video capture guide recommends copying the frame and returning at once. The callback records the dimensions from `GetStreamWidth()` and `GetStreamHeight()`, copies `GetBufferLen()` bytes starting at `GetYBuffer()`, and puts the copy on a queue for another thread:

```cpp
void onRawDataFrameReceived(YUVRawDataI420* data) {
    Frame copy;
    copy.width = data->GetStreamWidth();
    copy.height = data->GetStreamHeight();
    memcpy(copy.buffer, data->GetYBuffer(), data->GetBufferLen());
    frameQueue.enqueue(copy);  // Let separate thread process
}
```

The reason is the official documentation's warning, quoted in the guide, that heavy operations inside raw data callbacks may cause delayed or lost data. Her analysis runs on the thread that consumes `frameQueue`.